**One dashboard for three subsidiaries**

A platform engineer at a holding company builds an internal dashboard that should show Claude activity for only three of the group's organizations. His first version fetched everything for the parent organization and threw most rows away.

The Claude Compliance API offers a filter for this. On `GET /v1/compliance/activities`, the `organization_ids[]` query parameter restricts results to the organizations named. Each value can be an `org_...` ID or an organization UUID, and one request accepts up to 20 of them. To find the right IDs, he calls `GET /v1/compliance/organizations`.

```http
GET /v1/compliance/activities?organization_ids[]={org_id_a}&organization_ids[]={org_uuid_b}
anthropic-version: 2023-06-01
```

Some sign-in, failed sign-in and sign-out activities, and some parent security setting changes, are copied to each organization they apply to. A parent organization key never returns those copies, even with this filter.